# Worked Example: A Bank Reconciliation

The reconciliation skill in Anthropic's finance plugin (repository anthropics/knowledge-work-plugins) defines a bank reconciliation as a comparison of the general ledger (GL) cash balance with the bank statement balance, both as of period end. Three kinds of item are identified first: outstanding checks (issued but not cleared at the bank), deposits in transit (recorded in the GL but not yet credited by the bank), and bank charges, interest or adjustments not yet in the GL. Both sides are then reconciled to an adjusted balance.

The layout below is the skill's standard format, filled with made-up amounts.

```
Balance per bank statement:         $50,000
Add: Deposits in transit            $4,000
Less: Outstanding checks           ($6,500)
Add/Less: Bank errors               $0
Adjusted bank balance:              $47,500

Balance per general ledger:         $47,480
Add: Interest/credits not recorded  $60
Less: Bank fees not recorded       ($40)
Add/Less: GL errors                 $0
Adjusted GL balance:                $47,500

Difference:                         $0.00
```

The $4,000 deposit and the $6,500 of checks fall into the skill's Category 1, Timing Differences. That category also holds transactions posted in one system but pending interface to the other, and transactions awaiting approval to post. Such items should clear within the normal processing cycle, typically 1-5 business days, and need no adjusting entry.

The $60 of interest and the $40 fee belong to Category 2, Adjustments Required. Unrecorded bank charges (bank fees, wire charges, returned item fees) and unrecorded interest sit there with recording errors, missing entries and classification errors. Each calls for an adjusting journal entry to correct the GL or subledger.

The skill is not financial advice, and qualified financial professionals should review the result before sign-off.